# Worked example: a bug fix through the Claude Tag session loop

Every Claude Tag session, in any Slack channel, follows the same five steps. This example traces them through a code request in an engineering channel.

**1. The session starts.** Priya posts `@Claude the date parser drops the timezone, can you fix it?` The task needs a working session, so one begins in a thread under her message. A scheduled routine is the other way a session starts.

**2. A sandbox builds.** The thread gets its own isolated, ephemeral working environment, in which Claude can read documents, run code, build charts and open pull requests.

**3. The working loop runs.** Claude works with the channel's access and edits its checklist, a live task list, in place. For code, it clones the GitHub repository into the sandbox, makes the edits there, and pushes them back to GitHub as a branch or pull request.

**4. The result lands in the thread.** Here it is a pull request. Other requests end in an answer, a doc or a chart. The sandbox runs the same engine that powers Claude Code on the web, Anthropic's agent for writing and running code, which explains why Priya receives a working artifact rather than chat.

**5. A quiet period follows.** The sandbox is released, and the Slack thread persists.

Later, a teammate replies in the same thread to ask for a test covering the fix. That reply rebuilds the sandbox and the loop starts again.